A customer reads a proposal that has only a scope section and assumes ductwork is part of the job, when it wasn't. The remedy is a written list of exclusions: items a reasonable customer could take to be covered but that are not. This "not included" list is called for by the gotchas file of the proposal-builder skill in Anthropic's Small Business plugin. According to that file, no other source of lost margin in service businesses is larger than scope disputes, and each dispute begins with something left unwritten.